**Remove connector** deletes a Claude Tag connector together with all its credentials, the logins Claude holds to act in that tool from Slack. The option is in the menu at the top of the connector's page. It has one prerequisite: if a bundle, a group of access listed on the **Bundles** tab, holds one of the connector's credentials, delete that credential on the bundle's page first.